Google Drive, Gmail and Google Calendar each have a plugin in the Claude Marketplace that connects the app to Claude. The Google Drive plugin searches, reads and uploads files. The Gmail plugin drafts replies, summarizes threads and searches the inbox. The Google Calendar plugin manages a user's schedule and coordinates meetings. All three appear among the marketplace's "Most popular" plugins.